An engineering manager at a media startup drafts a quarterly report on his team's new AI coding assistant. His first draft has one chart, which counts how much code was written, and he suspects that the number says little about the value delivered.

His doubt matches the position in Anthropic's guide "Scaling agentic coding across your organization." The guide calls lines of code "a notoriously spotty metric." It reports that teams are going beyond that count and finding both quantitative and qualitative ways to quantify the impact of agentic coding. Among the approaches that it lists are time-to-completion, which tracks how long standard tasks take before and after adoption, and developer satisfaction surveys, which capture reduced time spent on repetitive tasks. The manager can add measures of both kinds next to his single chart.